The Tray.ai listing in the Claude marketplace has a Tools section that names two tools. Tray.ai is a plugin that connects Claude to a user's applications for workflow automation, and its listed tools are these:

```
ct_log_activity_df0b4e00
ct_log_activity_write_c959ec6c
```

The listing gives only the identifiers, with no description of either tool.